`claudeCode.transcriptWidth` is a VS Code setting for Claude Code that gained a `full` option in version 2.1.349, which lets the chat fill the panel in the new look. The plan tab began following the same setting in the new look, so plans can be wider than before. That release also added a one-time notice when `~/.claude/CLAUDE.md` no longer loads because `CLAUDE_CONFIG_DIR` is set. Autosave improved as well: it also saves a file before Claude reads it with simple shell commands such as `cat` or `head`, and before some `sed` edits.